**Choosing where persistent files for Claude are kept**

A developer who wants control over the storage behind Claude's cross-conversation files has it by design, because the feature is client-side and the application implements the backend. Part of the work is already done for Java, C#, TypeScript and Python projects, whose SDKs include helper classes or functions for it. Access control is not part of the reference implementations and remains the developer's job. The feature in question is the memory tool of the Claude API, which operates on the `/memories` directory.